**Worked example: closing a dismissed matter with no lessons given**

Consider an in-house lawyer using the litigation-legal plugin from Anthropic's claude-for-legal repository. A case in her portfolio has been dismissed with prejudice, and she runs `/matter-close` with the matter's slug, the short name that identifies it. She supplies the resolution type, the date and the final cost. When the lessons step comes up, she says she wants to skip it.

Under the matter-close skill's instructions, Claude does not fill that gap. The skill rules out summarizing lessons the user didn't say, so the **Lessons:** field in the final `history.md` entry stays empty. A plausible retrospective assembled from the file would be an invention.

Claude also prepares the update to the matter's row in `_log.yaml`, the matter log, using this shape:

```yaml
status: closed
closed: [YYYY-MM-DD]
outcome: [resolution-type]
final_cost: [dollar amount]
last_updated: [today]   # close is the last touch; record it
```

For this matter, `outcome` is `dismissed`.

A short block for `matter.md`, the intake file, comes next. It opens with a `---` divider, followed by a `## Closed [YYYY-MM-DD]` heading with the date filled in. Beneath the heading sits a single paragraph summarizing the dismissal, along with a pointer sending the reader to the final history entry for detail.

Nothing has been written at this stage. The skill's confirmation step requires Claude to put the full close entry and the YAML changes in front of the lawyer first. She can see the blank lessons field and the `dismissed` outcome before they become part of the record.